**Keeping the old fingerprint when an MCP tunnel CA is replaced**

Cleanup after a Claude Enterprise MCP tunnel domain or ID fix includes comparing certificate authority (CA) fingerprints and revoking credentials on the wrong tunnel, and both steps use the old fingerprint if the CA was replaced. Write it down when you replace the CA that the setup component created. That replacement is due immediately when the server certificate is setup-issued and an Owner sees the install's fingerprint revoked on the correct tunnel's page, under **Certificates**. On research preview tunnels, this applies from release 3.0.0.